Your test server is where you check sign-up from a connector, a beta flow of signing in with Claude on Claude Platform, so deploy your changes there first. The check needs:

- A browser that isn't logged in to your product.
- A Claude account that appears on the test app's **Test users** list.
- An email address on that Claude account with no account on the test server.